**Which computers have loaded a managed Claude Code hook**

To learn where a hook from the Enterprise Admin Console has been loaded, query the organization's OpenTelemetry collector for records where `hook_source` is `policySettings` and `hook_event` equals the hook's event, for example `PreToolUse`, then collect their `host.name` values. These are `claude_code.hook_registered` events, which Claude Code emits once per hook. The list can overstate coverage. Each event gives only the hook's event and type (`hook_type`), never the program it runs, and a machine's own managed-settings hooks carry the same `policySettings` value as the console's.